**Reference sheet: the two agents in `anthropics/commerce-agents`**

The `anthropics/commerce-agents` repository is Anthropic's blueprint for building commerce agents on Claude. Anthropic describes its contents as the harnesses, patterns and guardrails an engineering team needs to have a commerce agent running in days. Its reference implementations cover a shopping agent and a merchant agent for retail, travel, telecom and ticketing platforms.

Anthropic's accompanying guide, dated September 2, 2026, defines a commerce agent as one that simplifies buying and selling across an online catalog, and it describes two audiences. For consumers, an agent searches, compares, substitutes and assembles an order such as a retail cart, a travel itinerary, a mobile plan change or held seats for a show. For the business, an agent answers sales questions, runs promotions and campaigns, and manages inventory and pricing.

Each reference agent divides its instructions between a system prompt and skills, which are instruction sets loaded into the agent when needed.

**Shopping agent.** The system prompt carries grounding, cart and checkout semantics, presentation rules and product search. Five skills cover the remainder:

- `search-discovery`
- `purchase-research`
- `planning-goals`
- `customer-care`
- `memory-personalization`

**Merchant agent.** It splits the same way and also has five skills, one for each operational domain:

- `performance-insights`
- `catalog-listings`
- `inventory-operations`
- `pricing-promotions`
- `marketing-campaigns`